Two supports that ask a student to do identical mental work are redundant, so the extra one gets removed under the ELA (English language arts) rules of Anthropic's `k12-lesson-differentiation` skill. A pairing survives only if the two differ in mode, as a linguistic frame and a visual organizer do. The order of decisions is fixed: Claude is told to settle on the main support before considering any addition, and that main support is what the rules call the primary scaffold.